A claude.ai project that nobody has used has no spend or activity, so sources of project IDs that depend on spend or activity leave it out. For a complete inventory to use with the project tag endpoints (beta), covering unused projects and deleted classic projects too, the source is the Compliance API's List projects. Each ID comes back as `id`, provided the Compliance API is on and the `read:compliance_user_data` scope is granted.